**A conversation after a CA rollback on a Claude Enterprise MCP tunnel**

An engineer and an Owner are checking an MCP tunnel in Claude Enterprise as part of a compromise response. The engineer has listed the certificate authorities (CAs) that should be on the tunnel, and the Owner is reading **Certificates** on the tunnel's page.

**Owner:** Your list has one fingerprint. The page shows two certificates.

**Engineer:** Last month we moved to a new CA and then went back to the old one. The proxy on our added host might still serve a certificate from the new CA.

**Owner:** Then the new CA's fingerprint belongs on the list. That rule covers proxies on added hosts too. What is it?

**Engineer:** We never recorded it.

**Owner:** An unrecorded CA can account for one certificate, but only if three things are true. First, one of the cases for adding an extra CA applies, and a return to the old CA is one of them. Second, a running proxy might still serve that CA. Is the added host's proxy running?

**Engineer:** Yes. And third, we have no record of the fingerprint.

**Owner:** All three hold, so I revoke no certificate on this tunnel, and I contact our Anthropic account team.

**Engineer:** Does that end the check?

**Owner:** No, I still go through each token on the tunnel.

**Engineer:** What if that proxy had been stopped?

**Owner:** The second condition would be false, and the unrecorded CA would account for nothing on the page.